A potential security issue should not be posted as a public GitHub issue, even though the issue tracker is where ordinary bugs and feature requests go. The person who finds it is asked instead to notify AWS/Amazon Security, using the AWS vulnerability reporting page (aws.amazon.com/security/vulnerability-reporting). This rule is written in the contributing guidelines for Anthropic's Prompt Engineering Interactive Tutorial, Bedrock edition.